`refresh` (`Refresh` in C# and Go) is the block that decides when an `mcp_oauth` vault credential call starts failing from a `limited` cloud sandbox in Claude Managed Agents (beta). A create or update that includes it already returns 403, for a key from any organization. With no such block, creating the credential or updating its `auth` (`Auth` in C# and Go) also ends in 403, but later: in stages from December 14, 2026 with another organization's key, and from a later date with the session's organization's key.